Whether a Claude model can be told to skip its reasoning has no platform-wide answer. It depends first on the model, because certain models refuse the option outright, and then on the effort level, because models that allow it do so at some levels. Code that moves from one Claude model to another, or from one effort level to another, can't assume the option still applies. This holds for both Claude API settings in question: turning thinking off, and turning off up-front thinking.